**Q: Can the Claude Security plugin look at just my uncommitted work, or does it always scan everything?**

You can choose either scope. The Claude Security plugin for Claude Code, released in beta on Jul 22, 2026, is able to check an entire codebase for vulnerabilities, and it can also limit itself to your own changes before you commit them. A developer who has edited a few files can run the narrower check ahead of the commit, while someone who wants the full picture can point it at the whole project. As for which projects qualify, Anthropic states that the plugin works on any repository you can clone.